**How do I look up info about a file I have in the Claude API if all I have is its ID?**

Send a GET request to the Get File Metadata endpoint, `GET /v1/files/{file_id}`, with your file's ID in place of `{file_id}`. The endpoint belongs to the beta files part of the Claude API reference, and its job is to return metadata that describes the file. Against the Claude API at api.anthropic.com, the call looks like this:

```bash
curl https://api.anthropic.com/v1/files/$FILE_ID \
    -H 'anthropic-version: 2026-10-21' \
    -H "Authorization: Bearer $ANTHROPIC_API_KEY"
```

A successful response is a JSON description of the file, with details such as its filename, MIME type and size in bytes.